**`SimpleSpanProcessor(ConsoleSpanExporter())` as a first tracing test in Python**

`SimpleSpanProcessor(ConsoleSpanExporter())`, added to a `TracerProvider`, makes OpenTelemetry print each span to the console. With the Anthropic Python SDK, this setup lets you look at spans before any observability platform is connected. Register the provider with `trace.set_tracer_provider()`, create an ordinary `Anthropic()` client, and send one message. The output contains a single span named `anthropic.messages.create`.

```python
from anthropic import Anthropic
from opentelemetry import trace
from opentelemetry.sdk.trace import TracerProvider
from opentelemetry.sdk.trace.export import ConsoleSpanExporter, SimpleSpanProcessor

provider = TracerProvider()
provider.add_span_processor(SimpleSpanProcessor(ConsoleSpanExporter()))
trace.set_tracer_provider(provider)

client = Anthropic()
client.messages.create(
    model="claude-opus-5-6",
    max_tokens=1024,
    messages=[{"role": "user", "content": "Hello, Claude"}],
)
```